`gha-main` is an example Anthropic federation rule for Workload Identity Federation, trusting GitHub Actions runs on a repository's `main` branch to authenticate to the Claude API. Its `match` object checks the subject prefix, the audience and the `repository_owner` claim. Its `target` is a service account, and it sets a workspace, an OAuth scope and a 600-second token lifetime.

```json
{
  "name": "gha-main",
  "issuer_id": "fdis_...",
  "match": {
    "subject_prefix": "repo:your-org/your-repo:ref:refs/heads/main",
    "audience": "https://api.anthropic.com",
    "claims": {
      "repository_owner": "your-org"
    }
  },
  "target": {
    "type": "service_account",
    "service_account_id": "svac_..."
  },
  "workspace_id": "wrkspc_...",
  "oauth_scope": "workspace:developer",
  "token_lifetime_seconds": 600
}
```